**`claude_code.plugin_event`**

`claude_code.plugin_event` is the name under which a mod's own records reach your OpenTelemetry collector. A mod is code in a Claude Code plugin that works through `$` calls and event hooks. Claude Code 2.1.333, released November 30, 2026, opened this path to any mod, letting it send records of its own to the collector.